# Flashcards: browser use tool models, platforms and streaming

Each card concerns `browser_toolset_20260801`, the toolset that lets Claude operate webpages through the Messages API in a browser your application runs.

**Card 1**
*Front:* Which platforms have the same browser use model list as the Claude API?
*Back:* Microsoft Foundry (hosted on Anthropic), Claude Models on Google Cloud (Anthropic managed) and Claude Models on Google Cloud (Google managed).

**Card 2**
*Front:* Recite that shared list.
*Back:* Claude Fable 5.2, 5.1 and 5; Claude Mythos 5.2, 5.1 and 5; Claude Opus 5.6, 5.5, 5 and 4.8; Claude Sonnet 5.6, 5.5 and 5; Claude Haiku 5.5.

**Card 3**
*Front:* Which four of those models are absent from the Amazon Bedrock list?
*Back:* Claude Fable 5.2, Claude Mythos 5.2, Claude Opus 5.6 and Claude Sonnet 5.6.

**Card 4**
*Front:* Which models does Amazon Bedrock support for browser use?
*Back:* Claude Fable 5.1 and 5; Claude Mythos 5.1 and 5; Claude Opus 5.5, 5 and 4.8; Claude Sonnet 5.5 and 5; Claude Haiku 5.5.

**Card 5**
*Front:* Does the Amazon Bedrock list also describe Amazon Bedrock (bedrock-runtime)?
*Back:* No. That platform is listed separately, with a different set of models.

**Card 6**
*Front:* Claude Mythos 5.1: Claude API, Amazon Bedrock, or both?
*Back:* Both.

**Card 7**
*Front:* You stream a response and Claude calls the `navigate` member. In how many pieces does its `input` arrive?
*Back:* One. Every member's `input` is delivered as one complete `input_json_delta`; arguments are not streamed incrementally.